Turning to async tools on the Claude Messages API (select models, Claude Sonnet 5 among them) makes sense once you see what happens in their absence. Without them, Claude receives no tool results at all until the slow tool has returned. The delay covers even the quicker tools that Claude called at the same time, so their output waits on the slowest call. Async tools let your application answer the slow call right away and send its result when it is ready.